"We have tests," says the lead on a car-wash membership chatbot built on Claude, pointing to a spreadsheet of sample questions that a colleague clicks through in the staging site. She wants to start improving answer quality in measured rounds.

The `/claude-api hillclimb` flow does that work, and it opens by asking for a runnable eval. The term has a specific meaning: a script started from the command line that exercises the app's flow against a fixed set of prompts and prints a score. The flow also needs two details about it, namely the command itself and the place where it writes per-case results.

A spreadsheet worked by hand does not meet the definition. Until such a script exists, the path is `/claude-api build-eval`, returning to the climb with a script and a baseline number.